The scope of a performance problem determines which Anthropic tool fits it. A problem that crosses multiple files or calls for architectural changes goes to the terminal tool, Claude Code. One slow function, an optimization approach that needs validating, quick analysis with no environment to set up, ideas to share with others or a second opinion on tradeoffs all point to the browser-based Claude.ai. Anthropic makes this division in "Optimize code performance quickly," its claude.com article of October 6, 2025.